**Claude built my pipeline deck from CRM data. What do I check first?**

Start with the pull date in each footer, meaning the date the report was taken from your CRM. Pipeline numbers change from day to day, so if deals have changed since that date, ask Claude to pull the report again. Second, compare the totals, stages and risk flags with your CRM and with your own view of each deal. The third check applies to anything headed to a customer: read it for internal numbers such as pipeline coverage or deal size, and remove any you find. To have pull dates to check, ask Claude in your request to cite the report and its pull date in every footer.